Imagine a shopper who thanks a helpful agent and, in the same message, asks for money back on a faulty item. Both `Support, Feedback, Complaint` and `Refund/Exchange` could describe part of it. Anthropic's example routing prompt does not allow Claude to list the two: it permits one intent per request and asks for whichever applies most. That instruction, written with "ONLY ONE" in capitals, makes the prompt a single-label classifier.